**I'm new to MCP. I connected a couple of servers to Claude Code and heard they can share "resources". How do I see what's there?**

Type `@` in your Claude Code prompt. Resources are pieces of content that an MCP server exposes for you to reference, and you mention them with `@` much as you mention files. The autocomplete menu lists resources from all your connected MCP servers right alongside your files. Resource paths are fuzzy-searchable in that menu, so you can search instead of typing an exact path.

One exception matters if you script Claude Code: when you run it with `claude -p`, a resource mention stays plain text.